A startup founder keeps her coding assistant on an older model running at full strength because she assumes the newer one would cost more. Anthropic recommends testing stronger models at lower effort, the setting for how hard Claude works, since they can be cheaper than a weaker model at high effort. Its article "Reducing cost and improving performance with Claude Platform" reports that on CursorBench 3.2, Claude Fable 5.1 at low effort matched Fable 5 at high effort at a third of the cost. Two things made it cheaper. At low effort it did less work per task, and its prompt-cache reads (reuse of an already processed prompt prefix) were priced at $0.25 per million tokens versus $1.00 for Fable 5. Even at Fable 5's prices, Fable 5.1 at low effort would have cost about 40% less.